**Which field do I switch on to route a browser action?**

*Writing my first executor. I expected a single tool called "browser" with the command tucked inside the arguments.*

Switch on `name`. With the Claude API's browser toolset (`browser_toolset_20260801`), each call is a `tool_use` block, and its `name` is the member tool, meaning the individual action: `navigate`, `left_click`, `type`, `read_page`, `screenshot` and so on. The word "browser" shows up in a different field, `"toolset_name": "browser"`.

The `input` object holds only the parameters of that one member tool, so the command isn't in there. A table mapping member names to handler functions works well: look up the handler by `name` and pass it `input`. Claude often sends several such blocks in a turn, so run them in order.